"Do I send the whole file from the very first byte?" asks a student who is writing a program that plays a sound file into a Zoom call for a class project.

The answer is no, according to the Windows Meeting SDK guide in the Zoom plugin (partner-built/zoom-plugin in anthropics/knowledge-work-plugins). The guide describes a WAV file as two parts: a 44-byte RIFF header, followed by the audio data as 16-bit signed PCM samples. A virtual microphone, which is a custom audio source that replaces the meeting microphone, takes PCM audio, so the header is skipped and only the samples are sent. The guide's example opens the file in binary mode and moves past the header before reading:

```cpp
std::ifstream file(audio_source_, std::ios::binary);
// Skip WAV header (44 bytes for standard WAV)
file.seekg(44, std::ios::beg);
```

Its comment gives the 44-byte figure for standard WAV files.